The LawY plugin for Claude, according to its listing in the Claude marketplace, indexes the content of documents for two kinds of search: keyword search and meaning-based search. The listing says that this indexing helps users find relevant information and work more efficiently across large matters, a matter being a legal matter kept in LawY.